**I'm new to this. Claude's answer in my MCP chatbot ended mid-sentence. What should the client do with half a reply?**

Look at `stop_reason`, the field in the Messages API response that says why Claude stopped. The value `max_tokens` means the reply was cut off at the token limit. The client in the "Build an MCP client" tutorial does three things in that case: it shows the user the partial reply, states that the reply is incomplete, and leaves it out of the stored conversation. In TypeScript, the text blocks have already been collected into the output array `finalText` when this check runs:

```typescript
if (response.stop_reason === "max_tokens") {
  finalText.push("[Reply cut off at the max_tokens limit]");
  break;
}
```

The `break` comes before any push to `this.messages`, so the truncated assistant message never enters the history.